**`permissionMode` under a main conversation in `default` or `dontAsk`**

A Claude Code subagent's `permissionMode` frontmatter value is used as written when the main conversation is in `default` (Manual) or `dontAsk` mode. There are exceptions in which the subagent keeps the main conversation's mode, such as these two. The first is setting `bypassPermissions`, an exception that requires Claude Code v2.1.267 or later. The second is setting `auto` when auto mode isn't available to that subagent, for instance because a settings file sets `disableAutoMode` or because the subagent's model doesn't support auto mode.